**HTTP 410 while paging through per-user usage**

An HTTP 410 partway through a per-user token report means the pagination cursor expired, which can happen after the underlying data refreshes. The remedy is to start over at the first page. In normal paging, a response with `"has_more": true` supplies a cursor that goes into the next request's `page` parameter while every other parameter stays the same. That cursor is the `next_page` field of Get Per-User Token Usage (`/v1/organizations/analytics/user_usage_report`), a legacy Claude API endpoint for Claude Enterprise organizations with a `read:analytics` key.